A bug-bounty platform at a verified organization expects its duplicate-report checker to use 20 million input tokens and 4 million output tokens a month. The developer wants to know how much the model choice matters. At base prices per million tokens (MTok):

| Model | Input / output | Monthly cost |
| :--- | :--- | :--- |
| Claude Mythos 5.1 | $10 / $50 | $400 |
| Claude Fable 5.2 | $8 / $40 | $320 |
| Claude Opus 5.6 | $4 / $20 | $160 |
| Claude Sonnet 5.6 | $2 / $10 | $80 |
| Claude Haiku 5.5 | From $0.10 / $0.50 | From $4 |

Claude Mythos 5.1 has the highest base price of the five, and only organizations verified through Anthropic's verification programs can use it. Sending the same requests through the Batch API takes 50% off input and output, which brings the Claude Mythos 5.1 figure to $200.